The `input_transformations` field appears in a Claude API response and reports on thinking blocks, the pieces of earlier reasoning that your code sent back with the conversation. It lists the ones the API dropped or let through. The field belongs to preserved thinking, the feature that determines which of those returned blocks a supported model, such as Claude Fable 5.1, can use.